Claude Fable 5.1 is not a pure drop-in for Claude Fable 5 or Claude Mythos 5, because three API behaviors break. Forced tool use, with `tool_choice` set to `any` or `tool`, now returns a 400. Thinking blocks are bound to the model that produced them. Editing earlier turns of a conversation invalidates thinking blocks, a behavior called "preserved thinking".